**Could someone paste a working Python call where I choose the backup models for `claude-opus-5-5` myself?**

Here is one using server-side fallback, a beta of the Claude Messages API that reruns a refused request on another model:

```python
client = anthropic.Anthropic()

response = client.beta.messages.create(
    model="claude-opus-5-5",
    max_tokens=1024,
    fallbacks=[
        {"model": "claude-opus-5"},
        {"model": "claude-opus-4-8"},
    ],
    messages=[
        {"role": "user", "content": "How do I prevent buffer overflows in C?"}
    ],
    betas=["server-side-fallback-2026-07-01"],
)
print(response.model)
```

The call goes through `client.beta.messages.create`, and the beta must be sent with each request. The API tries the entries in order until one answers. The list can hold up to three, and each must be a permitted fallback model of the requested model. An entry may also change settings for its own attempt, such as `max_tokens`.